`thinking_mismatch_allowed` is the signal that the Claude API only recorded its preserved-thinking prefix check, the test of whether the conversation before a replayed thinking block is unchanged. It can appear when `prefix_mismatch_behavior` is unset. The leniency is not a guarantee, because defaults differ by model and by surface, and a later request can get a 400 instead. Production code should set `prefix_mismatch_behavior` explicitly and monitor the entries or the 400s.